**Exit code zero, no stack traces, a tidy score. Why would anyone distrust this eval?** I've shipped plenty of test suites, and clean runs have always been enough. This one grades a Claude-powered data-entry agent.

A clean run shows that the eval is runnable, which is different from trustworthy. The harness can execute perfectly and still mislead you, for example through a mean-versus-sum mixup in aggregation or a wrong expected value. Hill-climbing (tuning the app round after round against that score) on a broken measurement is worse than not hill-climbing at all: you improve an artifact, declare victory and ship nothing. For that reason `/claude-api hillclimb` places Step 0.5, a set of must-pass checks on the measurement, ahead of round 1.